Some of the teams that use Tomasz's weather-data service have upgraded their client software and others have not. He wonders whether he must run two copies of his MCP server, one for each generation, and whether he needs somewhere to track each connected client. With v2 of the MCP TypeScript SDK he needs neither. The handler returned by `createMcpHandler` serves clients on the 2026-07-28 protocol revision and older 2025-era clients from the same server factory, the function that builds an `McpServer`. It uses no sessions for either group.

```typescript
const handler = createMcpHandler(createServer);
```

Behind this handler the factory is called per HTTP request, so each request gets its own server instance. Tomasz registers his tools once inside `createServer` and mounts a single handler for both kinds of client.